Routing criteria other than intent deserve consideration when building an automated ticket routing system with Claude. Intent describes what the customer wants, but it might not be the only influence on where a support ticket goes or how it is prioritized. Examples of additional factors are urgency, customer type, SLAs (service level agreements) and language.